**My understanding is that an Outcomes grader result is pass or fail: `satisfied` means finished and anything else means it's still revising. Is that right?**

No, four results end the loop. In Claude Managed Agents (beta), an Outcome has a grader agent check the writer agent's work against a rubric, and each verdict arrives as `result` on a `span.outcome_evaluation_end` event. The terminal values are `satisfied`, `max_iterations_reached`, `failed` and `interrupted`. The verdict `needs_revision` is the non-terminal one: the writer revises and the loop continues.

Code that waits only for `satisfied` misses the other three endings. The cap behind `max_iterations_reached` is `max_iterations` on the `user.define_outcome` event, which defaults to 3 and has a maximum of 20. One cause of `failed` is a task description and a rubric that contradict each other.